**Environment checklist for `anthropic` Python 1.x?**

*Strings and files only, please. Coming from 0.x.*

Two groups of signals apply.

**A Python 3.9 floor**, since 1.x needs Python 3.10+: search for `requires-python`, `python_requires`, `python-version`, `py39` and `3.9` in manifests, CI config, `tox.ini`, `noxfile.py`, `.python-version` and `Dockerfile`. Raising the floor is the project owner's decision. On 3.9, `pip` keeps resolving the last 0.x release, so nothing breaks until the project moves.

**Pins to change:** search for `anthropic` entries in manifests and lockfiles, plus `httpx-aiohttp` and `httpx_aiohttp`. Remove `httpx-aiohttp` if it is pinned only so that `DefaultAioHttpClient()` works, because the aiohttp transport ships inside the 1.x SDK.